**Can one update request rename a Claude Managed Agents session, change its MCP servers and attach a different vault?**

The first two are allowed, but the third gets the request rejected. A session update can override `title`, `metadata`, and the session-local `agent.tools` and `agent.mcp_servers`. The `metadata` object holds your own key-value pairs and is limited to 8 keys.

`vault_ids`, the session's references to MCP credentials, is create-only. Any update request that sets it is rejected, so leave it out of the payload and decide on vaults when you create the session. Plan this ahead if a server that you might add later needs credentials. One more field has a narrower rule: an update can only change or remove `budget`, the session's spend cap.